Delete project can leave both chats and remote sessions behind. On a project in claude.ai's new projects experience, this Compliance API endpoint (Claude Enterprise only) deletes the project together with its remote sessions, attachments and the memory Claude keeps for it, yet some of the remote sessions can remain. Some chats can remain too. Removing a surviving chat takes a separate call to Delete chat.